Over a long evening, a hobbyist game developer has fed Claude Code sprite sheets, level screenshots and a few design documents. Now every message returns the same line:

```text
API Error: 400 Request rejected as unprocessable by the model (too many or oversized images, or unsupported parameters)
```

She searches her project for the text and finds nothing, because the wording belongs to the API. It is the API refusing a request that the model can't process.

When this message keeps appearing in a Claude Code conversation that holds images or documents, she can remove them herself. Pressing Esc twice lets her step back past the turns that added them. If she doesn't need the conversation any longer, running `/clear` starts fresh.